The Probe SDK source map is a reference file in the probe-sdk skill of the Zoom plugin, a partner-built plugin in Anthropic's knowledge-work-plugins repository on GitHub. It records which crawled Zoom documentation the skill draws on, stored locally under `tools/zoom-crawler/raw-docs/`. One page comes from developers.zoom.us and four come from marketplacefront.zoom.us:

```
developers.zoom.us/docs/probe-sdk/get-started.md
marketplacefront.zoom.us/sdk/probe/index.md
marketplacefront.zoom.us/sdk/probe/Prober.md
marketplacefront.zoom.us/sdk/probe/Reporter.md
marketplacefront.zoom.us/sdk/probe/global.md
```

Separately from these crawled pages, the file names `zoom/probesdk-web` as its external validation source.